**Confused by the naming. A colleague counts three key types in Claude Enterprise: admin, compliance, and analytics. Is that right?**

Your colleague is counting one type under three names. All of them are Enterprise Admin API keys, the keys that manage and report on a Claude Enterprise organization. The two extra names describe which scopes a key holds:

- **Compliance Access Key:** an Enterprise Admin API key whose scopes are all Compliance API scopes.
- **Analytics API key:** an Enterprise Admin API key whose sole scope is `read:analytics`.

Both names apply only when the key holds nothing else. A key that combines `read:analytics` with Compliance API scopes fits neither label and is simply an Enterprise Admin API key.